AES was already using Google Cloud when it built its Claude-powered safety audit solution, and Anthropic's case study says that this familiarity accelerated development and deployment. AES Data Scientist Dr. Marwan Sherri explained: "We're very familiar with Google Cloud. To launch anything through Google Cloud, we need an API call integration so we can integrate the tool inside Google Cloud with the project-based configuration to solve related issues like permission levels or the service account."